**I'm new to the Claude API. I gave Claude some tools, and the response came back with a stop reason of "tool_use". Did something break?**

Nothing broke. A `stop_reason` of `"tool_use"` signals that Claude has determined a tool is needed for the query and has constructed a tool use request. That is the meaning given by the reference answers in the evaluation set of the Claude Cookbook's Retrieval Augmented Generation guide (July 2, 2024).

Treat the response as a request addressed to your application. It carries the tool name and the input, and your client is expected to run the tool code and send the result back to Claude.